**Post-incident review: a tunnel host with an unknown login**

**Scope.** One research preview MCP tunnel in a Claude Enterprise organization. Its page says "Use connect tokens for this tunnel," and it runs a release before 3.0.0.

**Finding.** An unrecognized login appeared on the host that runs the tunnel stack. A Tunnels API key was later found in a script on the same host.

**What matched the procedure**

- An Owner began by revoking each active Tunnels API key.
- The team then opened the procedure for responding to a compromised MCP tunnel. For a tunnel with this banner or a **Beta token**, that is the next step when a cluster, host or Owner's account could be exposed. The procedure includes the check of each tunnel.
- An engineer noticed the release number and stopped a colleague from revoking an unfamiliar certificate. On a release before 3.0.0, the team asks its Anthropic account team for the check and revokes no certificate until then.

**What was missed**

The team nearly closed the incident after the compromise procedure. Because the key was also exposed, a further case applied. When both a key and a cluster, host or Owner's account could be exposed, the work runs in this order:

1. Revoke each active Tunnels API key.
2. Respond to a compromised MCP tunnel.
3. Follow the exposed-key case: treat each tunnel's Beta token as exposed, apply the beta tunnel steps (a permanent archive) to any tunnel marked "This is a beta tunnel," and check each tunnel.

**Action items.** Add the third stage to the closing checklist, and record each tunnel's release beside its name.